**The URL origin in Claude Code's post-authentication failure message**

The origin of an MCP server's URL is its scheme and host, plus the port when the URL names one, such as `https://mcp.example.com`. Claude Code prints it, along with the code, when authentication from `/mcp` completes but the connection still fails with an HTTP status or transport error code. The path and query never appear. For servers in local, project, or user scope or in managed MCP configuration, a `${VAR}` reference in the host stays unexpanded. A failure lacking a status or code shows error text without the origin.